# Worked example: log prompt cache use per request with a Claude Code mod

This JavaScript hook for a Claude Code mod reports how many tokens each model request read from the prompt cache and wrote to it. It handles `turn.step`, the event that fires when Claude Code is about to send one request to the model.

```javascript
on('turn.step', async function* ($, e, next) {
  const result = yield* next(e)
  if (result.usage) {
    $.ui.log('cache read ' + result.usage.cache_read_input_tokens + ' · wrote ' + result.usage.cache_creation_input_tokens)
  }
  return result
})
```

**Why `async function*`.** The event streams, so the hook has to be an async generator. `yield* next(e)` passes each piece of the response along as it arrives and then evaluates to the finished result, so Claude's reply streams on screen as usual.

**What `result.usage` contains.** It has the counts the Claude API reports for the request, `input_tokens`, `output_tokens`, `cache_read_input_tokens` and `cache_creation_input_tokens`, along with the `model` that answered. The `if` skips any result without token counts.

**What you'll see.** A dim transcript line follows each request. A turn (everything Claude does for one prompt) that calls tools makes several requests and so logs several lines. Subagents' requests trigger the hook too; test `e.agentId` to limit logging to the main conversation.

**Extending it.** The same `result` has `serverToolUses` on Claude Code v2.1.290 or later, which shows tool calls the API ran itself, such as calls to the advisor tool. Since Claude Code doesn't execute them, `tool.call` and `tool.check` hooks never see them. The field is missing from responses with no such calls, so check that it exists first.